One exhibit in a museum's audio guide came out with the wrong artist, and the developer needs to trace the handoffs: a lead agent briefed a researcher, which reported back. Searching the agents' ordinary text output does not show who addressed whom.

Multiagent sessions in Claude Managed Agents record cross-thread messages as their own event types. `agent.thread_message_sent` marks a message going out and carries `to_session_thread_id`, the destination thread. `agent.thread_message_received` marks a message coming in and carries `from_session_thread_id`, the thread it originated in.

The field name changes with the direction, so a tracing script reads the "to" field on sent events and the "from" field on received ones. Both are distinct from `agent.message`, which is the agent's text output. For a check without code, the Console session viewer, open to Developers and Admins, filters a session's events by type.